**Skipping user-level hooks and MCP servers too**

The hooks and MCP servers of the account running an Agent SDK process still run when `settingSources` is `["user"]`. To leave those out along with the working directory's own configuration, pass an empty list: `settingSources: []`. This doesn't block everything, since managed policy settings and some other inputs load regardless. Python SDK users should confirm their release, because an empty `setting_sources` list only works from a particular release on.